When someone wants default buttons such as Participants or Share taken out of the Zoom Meeting SDK's web UI, two details come before any fix: exactly which controls should go, and whether the motive is UX or compliance. A UX motive leads first to the supported options in Component View's `customize` object, and failing that, to setting expectations about which parts can and can't be controlled. That sequence is the recommendation of the Component View UI customization reference in the partner-built Zoom plugin for Claude (anthropics/knowledge-work-plugins).